**Q: I heard MCP clients now refuse every OAuth response that lacks an issuer parameter. Our identity provider doesn't claim to support that. Are our logins going to fail?**

That's a misreading of SEP-2468, the Model Context Protocol (MCP) proposal created 2026-03-25. Rejection for a missing `iss` (issuer) parameter applies where the authorization server advertises `authorization_response_iss_parameter_supported: true`. Servers that don't advertise support are unaffected by that change.

Two checks still apply to your provider. If it does send `iss`, the client compares it with the expected issuer and rejects a mismatch. Clients also validate metadata under RFC 8414 Section 3.3, which can expose existing issuer misconfigurations. The SEP says future SEPs and releases may make sending `iss` a MUST, so the current MCP specification is the authority.